**Q: I'm mocking API responses to unit-test my "should I resume?" function for Resumable Messages. Which cases do the fixtures need?**

Three shapes cover it. Resumable Messages (beta on the Claude API, header `resumption-2026-10-08`) let a paused turn continue with a resumption token, and your function should say yes only when `stop_details.resumption` is present and its type is `available`. Test a paused response that has such a token, a response whose `resumption` isn't `available`, and a response with no `resumption` field whatsoever. The third shape is what `end_turn` and `tool_use` stops look like. The last two both mean that resuming is over. In the Python SDK:

```python
def next_token(response):
    resumption = None
    if details := response.stop_details:
        match details.type:
            case "max_tokens" | "server_timeout" | "pause_turn":
                resumption = details.resumption
    if resumption and resumption.type == "available":
        return resumption.token
    return None
```